**Doesn't a project ID already identify its organization?**

*I left `organization_ids[]` off because the project ID seemed specific enough. Our Compliance Access Key spans several orgs, and the call fails.*

The ID alone isn't enough. A Claude Enterprise Compliance API remote session request with `project_ids[]` must cover exactly one organization, and omitting `organization_ids[]` includes every claude.ai organization that the key can read. With a multi-organization key, send the project's `organization_uuid` as the only `organization_ids[]` value. A request covering more than one organization returns a 400.

```bash
curl --fail-with-body -sS -G \
  "https://api.anthropic.com/v1/compliance/apps/sessions/remote" \
  -H "x-api-key: $ANTHROPIC_COMPLIANCE_ACCESS_KEY" \
  -H "anthropic-version: 2026-10-21" \
  --data-urlencode "organization_ids[]=91012d09-e48b-438e-a489-1bebfd8fa6f9" \
  --data-urlencode "project_ids[]=chan_01Hq7ZkXw3Tn5vB8mRc2LdPy"
```